A greyed-out Fable entry in `/model` has one meaning for Claude Code users on the Anthropic API as of release 2.1.277: their organization's settings have disabled it. The entry does not disappear in that situation, because the release changed `/model`, the command for picking a model, so that Fable is always listed on the Anthropic API.